To spare people from building from scratch what a coworker has already made with Claude, Anthropic introduced a page on December 9, 2026 that collects shared artifacts, the dashboards, calculators and similar tools that users create by describing them to Claude. Anyone who finds something useful there can use it or build a version of their own. The page is called Explore, it belongs to the Claude apps, and at launch it was a beta available on desktop and the web.